Suppose Claude, working in Claude Code, runs npm in a pnpm project, gets corrected, and then makes the same mistake a second time. Two misses on one convention or command is the trigger for writing it down somewhere Claude sees in each session. That place is CLAUDE.md, the persistent context loaded with every conversation. A standing rule such as "Use pnpm, not npm. Run tests before committing." is the sort of project convention it is meant to hold.